**My friend shared a Claude chat with me, and I forwarded the email to my sister so she could read it too. She says it won't open. Did I do something wrong?**

Forwarding can't work here. When someone invites you to a Claude chat, you get an email with their name, the chat's title and a link, and that link opens only for the address that was invited. Anyone else who receives the forwarded message is locked out.

The fix is on your friend's side. Ask them to open the chat on claude.ai, click "Share," enter your sister's email under People with access and click "Send." She will then get an invite of her own.